A group of developers behind the Claude apps gateway can draw on one monthly budget together, while every member still keeps an individual limit as well. Claude Code 2.1.316 introduced this arrangement under the name pooled group budgets. The spend limits admin API is where it is configured, through `pooled_budget`.